Ruben runs observability for a media company and wants Claude Code token counts and cost on his existing dashboards. His first idea was to ask each developer to point an exporter at the collector by hand.

Since developers sign in through the Claude apps gateway, its `telemetry` section handles this centrally. The Claude Code CLI sends metrics, logs and, when enabled, traces to the gateway using OpenTelemetry Protocol (OTLP) over HTTP. The gateway relays them verbatim to each destination listed under `forward_to`:

```yaml
telemetry:
  forward_to:
    - url: https://otel-collector.internal.example.com
      headers:
        Authorization: ${OTLP_TOKEN}
      metrics: true
      logs: false
      traces: false
```

Each destination defaults to metrics only. Logs and traces can carry full Bash commands, tool inputs and file paths.

If Ruben prefers to skip the relay, he names the collector in a gateway policy, and sessions export straight to it.